A chat message from the Azure engineer lists everything he could think of: vault address, key name, tenant, and the client ID of Anthropic's application. The developer of a home-brewing recipe advisor has to decide which of these to type into Claude.

She is adding a customer-managed encryption key (CMEK), an Azure Key Vault key that her company controls. The key details dialog box takes three of the values:

- **Vault URI**, the `uri` value copied during the vault check
- **Key name**, the name of the key in that vault
- **Tenant ID**, the `tenantId` value from the same check

**Client ID** stays blank, even though she has a client ID at hand. This holds on Claude Platform and Claude Enterprise alike. She confirms the key carries the **Organization tag** shown in the dialog box, then clicks **Add**. On Claude Enterprise, adding the key can't be undone.